When `allowed_modes` includes `none`, your AWS account can use that Claude model on Amazon Bedrock with zero data retention (ZDR) for your end customers. The value comes back from the request that AWS's data retention guide lists under "Check a model's effective mode and allowed modes", which only the `bedrock-mantle` endpoint has. A result without `none` means you stop: leave the account's retention mode as it is and contact your Anthropic account team. Run the check in every AWS region you use. An account or project that serves Claude Fable goes to the account team instead, because `none` can block Claude Fable.